So that it can say whether the ovens are still running, a bakery's ordering bot gets the current clock time in the first line of its system prompt. The long menu and allergen list follow. The developer marks those for reuse, moves the marks around, and sees no improvement.

Prompt caching in the Claude API matches a prefix byte for byte, up to each `cache_control` marker (a breakpoint). A timestamp interpolated into the system prompt's header differs from request to request, so everything after it is uncacheable wherever the markers sit.

Values that change per request, such as timestamps, UUIDs and random IDs, should be eliminated or moved to the very end of the prompt. The bakery needs the time, so it goes at the end of the newest message, after the last breakpoint:

```json
{"type": "text", "text": "<customer question> <current time>"}
```